An escape-room company's C# hint generator fills every login field from its settings file when it creates the Claude client. After the `Anthropic` package goes to version 13.0.0, this line throws an `ArgumentException`:

```csharp
AnthropicClient client = new() { ApiKey = apiKey, AuthToken = token };
```

C# SDK v12 accepted it and sent both values in separate headers. In v13 the client's credential is exactly one of `ApiKey`, `AuthToken` or `ClientOptions.Credentials`, and setting a second throws. A `null` value doesn't count as set.

Choose the credential that the app authenticates with. For the token, write:

```csharp
AnthropicClient client = new() { AuthToken = token };
```

If both values were needed, such as a gateway token plus a key, keep `AuthToken`, set `X-Api-Key` with `ExtraHeaders`, and have the gateway remove `Authorization` before forwarding.